Ivan, a database administrator, has one command that must never run in his repository. He added a line forbidding it to `CLAUDE.md`, the instructions file Claude Code loads each session, and asks if that is enough.

According to Anthropic's June 18, 2026 article "Steering Claude Code," it is not: when something absolutely must not happen, an instruction is the wrong tool. The article said Claude will follow the instruction most of the time, but can fail to follow a prompted rule under pressure, in a long session or an ambiguous situation, or due to a prompt injection in a file accessed as part of the task. A real guardrail needs to be deterministic, enforced through hooks and permissions. Ivan can use a `PreToolUse` hook, which inspects a call and exits with code 2 to block it.